Ninety-five percent is the share of a product that one Y Combinator partner credits to AI when describing startups in the YC program, whose codebases he says are built with AI-generated code. His words were: "A year ago, they would have built their product from scratch—but now 95% of it is built by an AI." The speaker is Jared Friedman, and the quotation appears in Anthropic's guide "The Founder's Playbook: Building an AI-Native Startup."